The `message` field is the only part of a Claude Managed Agents 429 that shows whether the monthly spend cap or a rate limit caused it. Managed Agents, like other APIs that omit the `enforced_spend_limit_reached` error code added by the Messages API, gives no code to check. Code should still not match on the message text. Set a limit on retries after any 429 instead, since a spend-cap 429 keeps failing until access resumes.